**Sharing with audio or optimizing for video in the Zoom Video SDK for Web**

To share a screen with audio in the Zoom Video SDK for Web, the field to set is `secondaryAudio`. Optimizing for video has its own flag, `optimizedForVideo`, and asking for a read receipt uses `requestReadReceipt`. Any of the three may be left out, since each is declared as an optional boolean. Together they form the whole of the `ScreenShareOption` interface.

```typescript
const options: ScreenShareOption = {
  secondaryAudio: true,
  optimizedForVideo: true
};
```